**How a Claude Managed Agents scheduled deployment treats its creator's access**

A scheduled deployment, a beta feature of Claude Managed Agents, performs runs on a schedule. On Claude Models on Google Cloud (Anthropic managed), the Anthropic-operated Claude API reached through a Google Cloud project, it doesn't re-check its creator's access at each run. Access is verified when the deployment is created. If the creator's Google Cloud access is later revoked, the scheduled runs continue. To stop the deployment, act on it directly: pause it, update it or archive it.